**Q: I assumed an LLM judge would fail my RAG answers whenever they're phrased differently from the reference, or say more than it does. Is that how the Claude Cookbook eval behaved?**

No. In the recorded end-to-end evaluation of the Claude Cookbook guide "Retrieval augmented generation" (July 2, 2024), the judge, Claude 3.5 Sonnet, graded on substance. It compared each Generated Answer (the pipeline's output) with the Correct Answer (the reference) and accepted different wording, different formatting and additional detail. An answer passed as long as it did not contradict the reference and did not leave out critical information. For example, an answer about sending images added file size limits and a per-request image maximum that the reference lacked, and Claude 3.5 Sonnet still returned `<is_correct>true</is_correct>`.